**Did the MCP tool fail, and which server was it on?**

Both answers are in the content of a Claude API response from `client.Beta.Messages.New` when the beta MCP connector is in use. The error flag is `IsError`, and the unparsed result comes from `b.JSON.Content.Raw()`; these are read from an `anthropic.BetaMCPToolResultBlock`. The server, tool and arguments are `ServerName`, `Name` and `Input` on an `anthropic.BetaMCPToolUseBlock`. A Go type switch separates them:

```go
for _, block := range response.Content {
    switch b := block.AsAny().(type) {
    case anthropic.BetaMCPToolResultBlock:
        fmt.Println("failed:", b.IsError, "raw:", b.JSON.Content.Raw())
    case anthropic.BetaMCPToolUseBlock:
        fmt.Println("server:", b.ServerName, "tool:", b.Name, "input:", b.Input)
    }
}
```